A paralegal needs a contract's term changed from 30 days to 60 as a tracked edit, leaving the rest of the sentence as it was.

When redlining, meaning recording edits as tracked changes, the docx skill in Anthropic's claude-agent-sdk-demos repository tells Claude to preserve the original run's RSID, the identifier in its `w:rsidR` attribute, for unchanged text. It does so by extracting the original `<w:r>` element, a run of text, and reusing it. The skill contrasts two versions:

```python
# BAD - Replaces entire sentence
'<w:del><w:r><w:delText>The term is 30 days.</w:delText></w:r></w:del><w:ins><w:r><w:t>The term is 60 days.</w:t></w:r></w:ins>'

# GOOD - Only marks what changed, preserves original <w:r> for unchanged text
'<w:r w:rsidR="00AB12CD"><w:t>The term is </w:t></w:r><w:del><w:r><w:delText>30</w:delText></w:r></w:del><w:ins><w:r><w:t>60</w:t></w:r></w:ins><w:r w:rsidR="00AB12CD"><w:t> days.</w:t></w:r>'
```

The bad version deletes and reinserts the whole sentence. The good one deletes only "30" and inserts "60", while the runs on either side keep `w:rsidR="00AB12CD"`.